# Incident review: tagging stopped after a credential swap

**Summary.** An operations team replaced the Admin API key used by its project tags service. From then on, each call that the service made to the Claude Admin API came back as `404`. Project tags are in beta.

**First theory: stale IDs.** On a request for a single project or tag key, `404` means that the API can't find that item, so the on-call engineer began comparing project IDs. All of them were correct.

**The test that settled it.** A second engineer listed the organization's tag keys, reusing the service's Admin API key and headers unchanged. That call also returned `404`, which shows that the endpoints weren't available to the request at all. Three causes were left to check:

1. The beta header `ce-project-tags-2026-10-09` is absent. It belongs on every request, and the service was still sending it.
2. The organization has no access to project tags. Tagging had worked in this organization the day before, so the team put this cause aside.
3. The key is for a parent organization. This was the cause: the replacement key came from the parent, while the projects sit in a different organization.

**Fix.** The team switched to an Admin API key from the organization that holds the projects. The next request failed with `403` and no error code, which points to a key that lacks the scope the request needs. A key with the required scope ended the incident.

**Follow-up.** The runbook now starts with the tag key listing whenever several requests return `404` together, and key swaps include a check of the key's organization and scope.